# Briefing: what stays fixed and what must be detected in a Zoom Meeting SDK Linux bot

**Document.** "High-Level Scenarios for Meeting SDK Linux" ships in the partner-built Zoom plugin within Anthropic's knowledge-work-plugins GitHub repository. It covers common bot architectures and patterns that hold steady across SDK versions, and it offers flexible approaches for coping with API changes.

**Stable: initialization.** The guide describes SDK setup as stable across versions. The bot sets three values on an `InitParam`: `strWebDomain = "https://zoom.us"`, `enableLogByDefault = true`, and `rawdataOpts.audioRawDataMemoryMode = ZoomSDKRawDataMemoryModeHeap`. It then calls `InitSDK(init_params)`.

**Stable: authentication.** JWT authentication carries the same label. A token generated from the SDK credentials goes into the `jwt_token` field of an `AuthContext`. After `CreateAuthService(&auth_service)`, the bot calls `auth_service->SDKAuth(auth_ctx)`.

**Variable, handled when compiling.** The field that holds a join token differs between versions. The developer defines macros describing which field is present, and the code picks accordingly, with `userZAK` as the final branch:

```cpp
#ifdef HAS_APP_PRIVILEGE_TOKEN
    params.app_privilege_token = token;
#elif defined(HAS_ON_BEHALF_TOKEN)
    params.onBehalfToken = token;
#else
    params.userZAK = token;
#endif
```

**Variable, handled while running.** Whether raw recording can start is tested at runtime on the meeting's recording controller. If `CanStartRawRecording()` returns anything other than `SDKERR_SUCCESS`, the guide falls back to local recording. That fallback has its own condition: `StartRecording(time, path)` is called only when `CanStartRecording(true)` returns `SDKERR_SUCCESS`.